Run the SDK worker within the sandbox itself if your Claude Managed Agents (beta) deployment gives every session a self-hosted sandbox of its own and the agent calls custom tools, meaning tools you implemented. The SDK worker (`EnvironmentWorker`, found in the Python, TypeScript and Go SDKs only) is the prebuilt worker that can serve such tools. The deployment style that this guidance applies to is called the sandbox-per-session pattern.